**Q: What does the Intercom plugin in the Claude marketplace actually do?**

The Intercom plugin is an Intercom integration for Claude Code. It connects your Intercom workspace to Claude Code so that you get real-time access to customer support data from your terminal. Once the workspace is connected, you can search conversations, analyze customer support patterns, look up contacts and companies, and generate customer profiles. The plugin also covers one development task: installing the Intercom Messenger, which is Intercom's chat widget, in your app. Most of its features therefore concern reading and analyzing support data, while the Messenger feature concerns adding Intercom to an application.